`repo` and `public_repo` are the GitHub token scopes relevant to Claude Managed Agents (beta). The `repo` scope is required to clone private repositories and to create pull requests. Reading issues and creating issues take `repo` for private repositories, or `public_repo`. Give the agent a fine-grained personal access token limited to the minimum permissions required, and avoid tokens that have broad access to your GitHub account.